Being eligible doesn't always put all of a customer's requests under zero data retention (ZDR). If a customer of yours ("end customer") qualifies but also serves Claude onward to customers of its own, ZDR can apply only to its internal use. Its other requests follow the same route as those of ineligible end customers. For the models your Platform Zero Data Retention terms cover, Claude Platform traffic therefore splits between two separate workspaces: one with ZDR for eligible traffic, and one with 30-day retention for the rest of your end customers' requests.